**How do I check an external key after setting it up?**

*We added an external key for our organization through the Anthropic Python SDK. Is there a dedicated call to validate it, or do I just retrieve it again and inspect the object?*

There is a dedicated call. The `external_keys` resource has a `validate` method whose only argument is the key's ID:

```python
result = client.organization.external_keys.validate(external_key_id)
```

This is a POST request, sent to /v1/organizations/external_keys/{external_key_id}/validate. Its return type is `ExternalKeyValidateResponse`. Retrieving is a different operation: `client.organization.external_keys.retrieve(external_key_id)` is a GET that gives you the `ExternalKey` itself.